A logistics company runs Slack Enterprise Grid, with one workspace for each regional business. The Nordic subsidiary has its own Claude organization and wants Claude in its channels, following its own instructions and charged to its own account.

Claude Tag, which lets people mention `@Claude` in Slack, supports this through a single-workspace pairing. When a Slack Org Owner or Org Admin sends `@Claude connect` in a channel of the Nordic workspace, Claude replies with two codes. The one beginning `workspace_` pairs only the workspace where the message was sent. An Owner of the subsidiary's Claude organization pastes that code into the pairing dialog. That pairing decides which Claude organization's settings and billing apply in the workspace's channels, here the subsidiary's. A workspace pairs with one Claude organization at a time, so the company should agree on the holder before connecting.